**Building a summarizer where the long document lives in the system prompt. Show me a typical cached request that doesn't involve tagging blocks?**

That is the automatic caching case in the Claude API. The system prompt stays a plain string, and a single `cache_control` field goes at the top level of the request. With the TypeScript SDK:

```typescript
const response = await client.messages.create({
  model: "claude-opus-5-6",
  max_tokens: 16000,
  cache_control: { type: "ephemeral" }, // auto-caches the last cacheable block
  system: "You are an expert on this large document...",
  messages: [{ role: "user", content: "Summarize the key points" }],
});
```

The API caches the last cacheable block in the request for you, and this is the recommended way to use prompt caching. Keep the document text byte-identical from call to call, because the cache matches on the prefix and any changed byte invalidates what follows it.